The volume check in self-hosted Claude Managed Agents on Docker Compose looks for `/workspace` volumes that have been idle past the limit, which is 7 days by default. It runs every hour and also at a restart. Because idle time can keep counting during a pause, the first check that follows an unpause can delete a volume that is over the limit. Resetting each session's idle time just before the unpause addresses this risk.